**Q: Local or cloud? I'd like the threads in a redesigned Claude project to work next to my own tools.**

At the September 17, 2026 beta launch in Claude Code, threads in redesigned Claude projects ran in the cloud. Threads are the parts of a project that do the work, and each one was a Claude Code cloud session. Anthropic said at the time that running threads on the user's machine, alongside local tools and code and behind the user's network, was "coming very soon." The announcement gave no specific date for local support.